The `modernize-transform` command of the code-modernization plugin has Claude show one representative behavior with the legacy code and the rewritten code side by side, using:

```
diff -y --width=160 <(sed -n '<lines>p' <legacy file>) <target file>
```

Two warnings come with this step. Claude is told never to pick a range that bears credentials, and to mask any credential-like literal in the transformation notes. The reason is that those notes live in `modernized/` and get committed.